**When the memory diagnostic is missing from the Claude Code menu**

Browsing the `/` menu in Claude Code won't turn up the command for investigating high memory usage. Claude Code hides a few commands from that menu until their full name is typed, and the heap snapshot command is one of them. Enter `/heapdump` in full to use it. Afterward, keep the resulting `.heapsnapshot` to yourself, as it may include credentials and the entire conversation, and attach just the `-diagnostics.json` file to a memory report.